Before launch, the developer of a C# bike-parts lookup agent on `claude-sonnet-5-5` wants a timing baseline: one run where every request uploads the whole conversation, to compare with the default run. The default run already sends short follow-up requests, although nobody configured that.

The cause is the SDK's beta tool runner, which uses a message thread by default. Message threads are a beta feature that keeps the conversation on the server for a short time, so later turns carry only new messages and the previous response `id`. The baseline run needs the opt-out, which is set when the runner is created:

```csharp
ToolRunner(parameters, tools, thread: false)
```

Other SDKs have equivalents: `tool_runner(..., thread=False)` in Python, `toolRunner({ ..., thread: false })` in TypeScript, and `BetaToolRunnerParams{DisableThread: true}` in Go. Without a thread, the API validates and tokenizes the full conversation again on each turn.